**Q: I want Code Mode to stay out of my `secrets` folder when it searches, but I'd like searching to work everywhere else. Should I write a `Grep` rule with that path?**

Write a `Read` deny rule in its place. In Claude Code's experimental Code Mode, the JavaScript that Claude writes can by default search with the `Grep` and `Glob` tools without running a `Bash` command. To restrict searches of one path, don't use a `Grep` or `Glob` path rule. Deny `Read` for the path:

```json
{
  "permissions": {
    "deny": ["Read(./secrets/**)"]
  }
}
```

Before you depend on this rule, check what `Read` rules cover in Claude Code. Putting `Grep` and `Glob` themselves in your `deny` rules would remove both tools entirely.